Sign in with Claude, the beta feature for using a Claude account in other apps, may ask a user to log in before the approval page even if they're already logged in to Claude. The user should check that the address is auth.claude.com, then log in with Google or their email address. Two messages concern login as well. "Sign in again to continue" means logging in to Claude again, and "Your organization requires single sign-on (SSO)" means logging in through the organization's SSO.